**Q: I'm new to hooking Claude up to databases. When Claude runs a query through the Starburst plugin, what kind of output comes back to it?**

According to the Starburst listing in the Claude marketplace, the Starburst MCP server returns results that are compact and structured. The listing ties that form to a purpose, describing the server as "returning compact, structured results for effective AI agent workflows." In other words, the output is intended for an AI agent such as Claude to work with as it carries out a task. These results come from the server's read-only SQL tool, `readOnlyQuery`, and the listing also says the server enforces result-size limits.